**Q: Okay, my RBAC group exists. Now how do I see who's in it and put someone new in, using Go? I went looking for `Members.New`.**

The method for adding is called `Add`. In the Anthropic Go SDK (anthropic-sdk-go), membership of an RBAC (role-based access control) group is managed through `client.Organization.RBACGroups.Members`. `List` takes a context, the group ID and `anthropic.OrganizationRBACGroupMemberListParams`, calls GET /v1/organizations/rbac_groups/{rbac_group_id}/members, and returns a `*pagination.PageCursor[anthropic.RBACGroupMember]`. `Add` takes a context, the group ID and `anthropic.OrganizationRBACGroupMemberAddParams`, POSTs to that same path, and returns one `*anthropic.RBACGroupMember`.

```go
// query: anthropic.OrganizationRBACGroupMemberListParams
page, err := client.Organization.RBACGroups.Members.List(ctx, rbacGroupID, query)
if err != nil {
	return err
}

// body: anthropic.OrganizationRBACGroupMemberAddParams
member, err := client.Organization.RBACGroups.Members.Add(ctx, rbacGroupID, body)
```